Reproducing, preparing derivative works of, publicly displaying, publicly performing, sublicensing, and distributing a Contributor's Contributions and those derivative works are the acts that Anthropic, PBC and recipients of the software it distributes are licensed to carry out. That copyright license is irrevocable, perpetual, worldwide, non-exclusive, no-charge, and royalty-free, subject to the terms of the agreement. It is granted in section 2 (Grant of Copyright License) of the Individual Contributor License Agreement v2.2 for Claude for Legal.